# Custom detekt rules in the Anthropic SDK for Java

The Anthropic SDK for Java gives Java applications access to the Claude API, and its repository, anthropics/anthropic-sdk-java, includes a module named `anthropic-java-detekt-rules`. The module holds custom rules for detekt, one of the two tools that the repository's lint script runs. These rules encode the Java SDK house style, meaning the "Kotlin source, Java callers" interop conventions that detekt's built-in rules can't express.

Three commands make up the working loop for someone iterating on a rule:

```bash
./gradlew :anthropic-java-detekt-rules:test   # unit tests
./scripts/detekt-baseline                     # regenerate config/detekt/baseline-*.xml
./scripts/lint                                # ktfmt + detekt
```

The first command is a Gradle task scoped to the rules module, and it runs the unit tests for the custom rules.

The second concerns the baseline. In this repository the baseline is the set of files matching `config/detekt/baseline-*.xml`, and it records violations that already exist and are to be fixed later. Contributors do not edit these files by hand. They run `./scripts/detekt-baseline`, which regenerates them, and the module's README asks for that script to be run after rule code is edited so that the violations are regenerated.

The third command, `./scripts/lint`, runs two tools: ktfmt and detekt.